An on-call analyst, Ibrahim, gets an alert about a security sensor install in Claude's virtual machine (VM) and has to write in the ticket whether the installer ran. The record doesn't settle it.

Claude Desktop's failed EDR (endpoint detection and response) install event has `edr_outcome_kind` set to `unknown`. Claude Desktop couldn't learn the result because the VM didn't answer in time, stopped or restarted, or gave an answer that the app doesn't accept. The script may or may not have run, and that is what Ibrahim should write.

Common values of `edr_outcome_reason` are `deadline_exceeded`, `vm_stopped` and `malformed_status`. Two more attributes narrow things down: `edr_malformed_check` says which check the VM's answer failed for `malformed_status`, and `edr_last_observed` gives the last state Claude Desktop saw for a run that was cut off.